**Q: My Claude-made widget shows message text. I figured iOS blanks that out automatically when the phone is locked. Does it?**

Not automatically. Two things have to line up for a widget made with Claude for iOS (in beta on the Pro, Max, and Ultra plans). First, the value has to be marked private. Claude tries to mark values such as money, health, and messages that way, and it can miss some. Second, iOS hides marked values on a locked device only if you turn off Lock Screen Widgets, found in the iOS Settings app under Face ID & Passcode.

With Lock Screen Widgets left on, iOS doesn't hide the private values. With it off, a value Claude failed to mark can still be visible.